A Claude Tag session that still has the old wording after an edit is behaving as designed. Suppose a session starts, and afterward someone replaces or clears the Bundle's text through the beta Claude Tag API for Claude Enterprise organizations. That session holds on to what it started with, because an `instructions` change through Update Bundle doesn't reach running sessions.